One federation rule might be enabled for both a development workspace and a production workspace, yet the Claude API token it mints can belong to only one of them. The exchange request has to make that choice, and without it the exchange fails. The same is true for a rule enabled across all workspaces, while a single-workspace rule simply yields tokens for its one workspace. In Workload Identity Federation, the request field that selects among the rule's workspaces is `workspace_id`.